# Code review: a credential helper that always opens a browser

This Bash script was submitted as the credential helper for Claude Desktop on 3P, the executable named in `inferenceCredentialHelper` that prints an inference token to stdout. `/opt/corp/bin/broker` and its subcommands stand in for the organization's own token tool.

```bash
#!/bin/bash
/opt/corp/bin/broker browser-login
```

The author also set `inferenceCredentialHelperTimeoutSec` to 900 so that users have time to sign in.

**Comment 1: the timeout is out of range.** That key bounds each run of the helper, defaults to 60 seconds, and has a maximum of 600. Choose 600 or less.

**Comment 2: the helper also runs during a session.** By default, when the credential of a running session is rejected, Claude Desktop executes the helper again with the environment variable `CLAUDE_HELPER_CONTEXT` set to `mid-session-refresh`. The purpose is to recover without interrupting the user, and a browser window defeats it.

**Comment 3: a longer timeout does not help there.** A mid-turn recovery run is also capped at 20 seconds, so that a slow helper can't stall the turn. The silent path, such as a cached token or a refresh-token grant, should finish comfortably inside that window.

Suggested revision:

```bash
#!/bin/bash
if [ "$CLAUDE_HELPER_CONTEXT" = "interactive" ]; then
  /opt/corp/bin/broker browser-login
else
  /opt/corp/bin/broker silent-refresh || exit 1
fi
```

The browser now opens only in the `interactive` context, where the user started a session and is present. Every other context takes the silent path and exits non-zero on failure instead of waiting for input. Claude Desktop treats that non-zero exit as a refresh failure and shows it to the user.